**Q: After updating Claude Code, every single edit in my session's mods folder asks for approval. Did I break something?**

Probably not, though there is something to check. Claude Code 2.1.326 deliberately changed edits in a session's mods folder to ask more often, and it reduced the number of folders that sandboxed commands can write to. More prompts are expected. If every edit asks, however, look inside the mods folder for a link that points to an unreadable path or a network path, and remove it. That is the fix the 2.1.326 release notes give for this case.